# Worked example: type, wait, scroll and evaluate in the Claude beta browser toolset

Suppose a search box on a web page already has focus, and the task is to enter a query, pause, move down the page and read a value. Four actions from the browser toolset of the Claude beta Messages API cover these steps. Each snippet shows the `input` of one call, with example values.

**1. `type`** enters a literal string at the current focus. The `text` field holds the string, and `tab_id` is optional.

```json
{ "text": "garden chairs" }
```

**2. `wait`** pauses for `duration` seconds. The value may be as low as 0 and no higher than 30. This action also accepts an optional `tab_id`.

```json
{ "duration": 2 }
```

**3. `scroll`** scrolls at a viewport position, so its `target` must be a coordinate target, meaning a point in viewport pixels. The `scroll_direction` is `"up"`, `"down"`, `"left"` or `"right"`. The optional `scroll_amount` counts scroll-wheel notches from 1 to 10, and leaving it out gives 3. A `tab_id` is optional here too.

```json
{
  "scroll_direction": "down",
  "target": { "type": "coordinate", "x": 400, "y": 300 },
  "scroll_amount": 5
}
```

**4. `javascript_exec`** runs the JavaScript in `text` in the page context, where the DOM, `window` and page variables are available. It gives back the value of the last expression.

```json
{ "text": "1 + 1" }
```

The script in step 4 is a bare expression, and its value is 2. Prefixing it with `return` would be wrong: `javascript_exec` code is written as the expression to evaluate and must not use `return`.